**How a helper tells the lead that it has finished**

Rafael, who maintains a document-processing pipeline, has worker agents write results to temporary files that the main agent polls. He would like the workers to report directly.

In the async subagents pattern of the Claude Cookbook recipe "Async multi-agent orchestration" (June 2026, Anthropic Python SDK and `asyncio`), a helper reports with the recipe's `send_message` tool. It names the recipients in `recipient_ids` and puts the text in `content`. A shared hub places the message in the inbox of the lead, the agent that spawned the helper, and the result confirms delivery:

```
[helper1] send_message({'recipient_ids': ['lead'], 'content': 'done, slept 1s'}) → delivered to ['lead']
```

In the sample run with Claude Opus 4.8 (`claude-opus-4-8`), each of the three helpers made one `sleep` call (a trivial stand-in for real work), one `send_message` call and one `wait_for_message` call to await further instructions. Rafael's workers can follow that shape with document processing in place of the sleep.